A Claude API harness that swaps a summary into its history while keeping recent turns leaves those turns holding `thinking` blocks that no longer match on preserved-thinking models like Claude Mythos 5.1. Without the `compact-2026-09-04` beta, the client cannot do keep-tail or background compaction in an append-only way, and simple, synchronous compaction is the recommended design. A harness that keeps one of these recurring patterns can remove the thinking from the turns it retains, or let the API discard the mismatched blocks from the swap onward by sending `drop_block`.